Four tabs, named all, connectors, skills and other, organize the things a person adds to Claude, and alongside them sit a search function and an Add option. Together these make up the interface of the Plugins page, the place in Claude, on the web and in the desktop app, for finding, adding and managing skills, connectors and plugins.